`limits.max_event_read_bytes` and `limits.max_model_request_bytes` are session size limits in self-hosted Claude Managed Agents. If you raised either one, copy its value into the old release's files when you roll back. Skip this for release 0.16.x or earlier, which doesn't start with either setting.